**"It feels like I'm delegating to a real team member"**

Daily briefings and calendar conflicts were the tasks that one executive founder handed to an AI agent acting as an executive assistant. Describing the experience, the founder remarked, "It feels like I'm delegating to a real team member." The quotation appears in Anthropic's case study of Lindy, the Claude-powered automation platform that the founder used for this work.